**Questions and answers on capturing detail with the process-doc skill**

The process-doc skill in Anthropic's Operations plugin, invoked as `/process-doc`, writes a standard operating procedure (SOP) from a Markdown template. These questions concern the parts of the template that hold fine detail.

*What does the template record about a single step?* In the Detailed Steps section, each step has a name and four fields:

```markdown
#### Step 1: [Name]
- **Who**: [Role]
- **When**: [Trigger or timing]
- **How**: [Detailed instructions]
- **Output**: [What this step produces]
```

*If the Who field holds a role, should a user still mention individuals?* The skill advises it. Its tip "Name the people" reasons that knowing who does what today helps get the process right, even if roles change.

*Where do unusual cases go?* They have their own section, Exceptions and Edge Cases, laid out as a table in which each scenario is paired with what to do about it:

```markdown
| Scenario | What to Do |
|---|---|
| [Exception] | [How to handle it] |
```

*How much weight does the skill give to those cases?* It ranks them first in value. Users are advised to include the exceptions, and the skill says that "Usually we do X, but sometimes Y" is the most valuable part to document.

*How is performance of the process described?* The Metrics section uses a three-column table, so that each metric appears with its target and with the method for measuring it:

```markdown
| Metric | Target | How to Measure |
|---|---|---|
| [Metric] | [Target] | [Method] |
```